Once placed in a Claude agent's system prompt, the block Anthropic calls "Payments, account numbers, and financial records" removes spoken or typed approval as grounds for moving money. Its wording covers payments, withdrawals and transfers alike: Claude is told never to initiate, send or release one, even after a person says they checked and approved it. Claude's part ends at preparing the payment request, and a human performs the release. This takes precedence, for payments, over Anthropic's autonomy-and-safety sample prompt, under which Claude asks before a risky action and proceeds when the person agrees.